The Human Resources plugin for Claude adds a set of HR skills at once, a skill being a saved set of instructions for one task. Its scope is people operations: recruiting, onboarding, performance reviews, compensation analysis, and policy guidance. After the plugin is added, its skills can be used in any chat by typing / and the skill's name. A team can also customize the plugin so the skills follow its own process.